Scoring for a sailing regatta stalls during the final race. The results assistant writes its history only after a command returns, so the last entry shows a step that worked and says nothing of the one that froze.

The recommended audit pattern for the Claude API's bash tool (`bash_20250124`) avoids that gap. The application, which runs every command Claude requests, routes all of them through one wrapper. That wrapper writes twice: it records the command before execution and the output after completion.

The order matters. Because the first entry exists before the shell starts working, a command that hangs or breaks the session still leaves a record. In the regatta's case the log would end with a command that has no matching output entry, which points to the step that stalled. Using a single wrapper means no code path reaches the shell unrecorded.